**What can I manage underneath a Claude Tag bundle from Python? I've found the bundle itself, but I assume there's more nested below it.**

There are five nested resources. The Anthropic Python SDK exposes them in beta under `client.beta.organization.claude_tag.bundles`, and each one covers a different part of a bundle:

- `plugins`
- `repositories`
- `credentials`
- `domains`
- `targets`

Every endpoint behind them begins with `/v1/organizations/claude_tag/bundles/{bundle_id}/`, followed by the sub-resource name. A bundle's domains, for example, are at `/v1/organizations/claude_tag/bundles/{bundle_id}/domains`. Because the bundle's ID is part of every one of these paths, you need it in hand before calling any method on the five sub-resources.